A ceramics maker sells mugs through her Instagram account and already uses Claude to draft product descriptions. She wonders whether something ready-made exists that would bring her Instagram work and a simple web page into the same conversation.

Saypage is a plugin in the Claude marketplace that covers this. Its listing is at claude.com/marketplace/plugins/saypage, where an "Add to Claude" link adds it. The plugin includes two kinds of component. One is a connector, also named Saypage, which connects to api.saypage.ai. The other is a set of skills for Instagram content and marketing tasks, such as writing captions, building carousels, answering comments and planning a week of posts. For the ceramics maker, the first step is to open that listing and choose "Add to Claude".